A colleague can't open a slide deck you built with Claude Slides until you grant access. Deciding who gets in, and at which level (view, comment or edit), happens through the Share control. Two conditions apply. Invited people must have a Claude account, and if you are on a Team or Enterprise plan, sharing with someone outside the organization depends on what an organization owner allows.